Sending a new OAuth client secret doesn't move an MCP (Model Context Protocol) OAuth vault credential from one token endpoint authentication method to the other. If the credential uses HTTP Basic (`client_secret_basic`) and the update names POST body authentication (`client_secret_post`), the Claude API stores the new secret and keeps HTTP Basic. The reverse case likewise preserves the existing method. Replacing the secret also has a precondition: one of those two methods must already be in use on the credential. These rules govern the `client_secret` field under `auth.refresh.token_endpoint_auth` in the beta Update a Credential endpoint.